The deployment checklist for a bike-rental support bot has a line reading "paste the secret key here." The engineer filling it in has searched the Claude Console and found no way to generate one.

Nothing is misconfigured. The bot runs on Claude Models on Google Cloud (Anthropic managed), which doesn't use API keys. Its setup creates a new Anthropic organization for the Google Cloud project, and API keys can't be created in the Claude Console for that organization.

Requests authenticate with a Google OAuth 2.0 access token in an `Authorization: Bearer` header, and they must not include `x-api-key`. The SDK client obtains the token from Application Default Credentials. If the bot runs on Cloud Run, for example, the client automatically uses the service account attached to the workload, so the checklist line can be deleted.